Priya, a backend developer, is writing a script that pulls the contents of one item her colleague built with Claude. She has its title, but she isn't sure what to put in the URL to point at it.

The Compliance API's Download Code Artifact Content endpoint identifies the item by ID, not by title. The route is `GET /v1/compliance/apps/code/artifacts/{artifact_id}/content`, and its single path parameter is `artifact_id`, a string. The value is the Artifact's tagged ID, which looks like `cart_abc123`:

```bash
curl https://api.anthropic.com/v1/compliance/apps/code/artifacts/cart_abc123/content \
    -H 'anthropic-version: 2026-10-21' \
    -H "Authorization: Bearer $ANTHROPIC_COMPLIANCE_API_KEY"
```

The content streams back as the response body. A `404` tells Priya either that no such Artifact exists or that her API key cannot read it.